An identifier beginning with `slws_` is how the Anthropic Terraform provider names a workspace when it is the level that a setting comes from. The `anthropic_beta_claude_tag_slack_workspaces` data source returns that value in a read-only string called `slack_workspace_id`. That string is the only attribute of the `slack_workspace` source level, which is found under `items.sources.instructions`, under `items.sources.model` and under `items.sources.reply_mode`.